"Built by educators, for educators" is the description given to a course that a union and an AI company created together. The union is the American Federation of Teachers (AFT), whose members are professionals in education, healthcare, and public service. The company is Anthropic, which makes Claude and works as a frontier AI safety company. Their joint result is the Claude Academy course AI Fluency for pK-12 Train the Trainer.